Naming the repository in a message is what gets the code into Claude's hands. When a thread starts, Claude holds no copy of the team's code, and the clone happens only after someone says which repository to work in. This is how Claude Tag behaves in a channel with the repository connected, so a bug-fix request in a thread should include the repository's name.